`allowManagedPermissionRulesOnly`, in Claude Code v2.1.284 or later, applies to the `allowed-tools` field of plugins from every source except four kinds. The `allowed-tools` field is where a plugin's skills and commands pre-approve tools. The exempt kinds are marketplaces in your managed settings, your organization's claude.ai marketplaces, Anthropic sources, and session-only plugins. Each kind carries its own conditions; for example, a marketplace of a member's own claude.ai uploads doesn't qualify.